**Workloads that gain from higher effort**

Higher levels of Claude's `effort` parameter spend more tokens in exchange for more capability, and two kinds of work benefit: agentic coding and complex reasoning. Claude Sonnet 5 gives a concrete case. Its `high` level suits complex reasoning, coding and agentic tasks where quality outweighs speed or cost, and its `xhigh` level is meant for the hardest coding and agentic tasks. In the Claude Messages API the level is passed as `output_config.effort`.